# Five kinds of subpoena compared: the `/subpoena-triage` classification

Anthropic's claude-for-legal repository includes a litigation-legal plugin for in-house litigation counsel. One of its skills, `/subpoena-triage`, handles a subpoena served on the company. In its classification step the skill sorts the document into one of five types, because each type carries different rules.

| Type | What it is | What the skill notes |
|---|---|---|
| Third-party document subpoena (civil) | The company is not a party to the litigation, and someone wants its documents | The usual objection categories are relevance, burden, privilege, and place of compliance or geographic reach |
| Third-party deposition subpoena | Someone wants an employee to testify | Scope, relevance and burden are at issue, a motion to quash is possible, and witness preparation is required |
| Party subpoena | The company is itself a party | It is discovery in a litigation already being tracked |
| Regulatory civil investigative demand (CID) | A demand from the FTC, SEC, DOJ or a state attorney general | The rules and posture differ, and it is "often more deferential but also more consequential" |
| Grand jury subpoena | A criminal matter | It falls outside the skill's scope and is flagged for immediate escalation to criminal counsel |

The two third-party types differ in what is demanded. A document subpoena asks for records, while a deposition subpoena asks for a person's testimony, so only the second entry mentions preparing a witness. A motion to quash is a request that the court set the subpoena aside.

These descriptions do not settle the law for any given forum. Before classifying, the skill has Claude research the applicable rule in its Step 0 (FRCP 45 for federal matters, the state equivalent otherwise), and the specifics of each type must be confirmed against that rule.